**Choosing a specific Git installation for Claude Code on Windows**

When Git is installed but Claude Code doesn't detect it, or you want one particular installation used, you can name its bash directly. First locate Git from PowerShell:

```powershell
where.exe git
```

Next, take the `bin\bash.exe` path within that installation and record it in settings.json, under `env`, as the value of `CLAUDE_CODE_GIT_BASH_PATH`. With Git in `C:\Program Files\Git`, the entry is:

```json
{
  "env": {
    "CLAUDE_CODE_GIT_BASH_PATH": "C:\\Program Files\\Git\\bin\\bash.exe"
  }
}
```